**I installed the Wix plugin for Claude and I assume I have to call its orchestrator by name before it does anything. Is that how it works?**

No explicit call is needed. To use the Wix plugin for development, you ask Claude to build features for your Wix CLI app, and the orchestrator skill activates automatically. The orchestrator is the plugin's skill that picks the right extension type, spawns implementation sub-agents and validates the result. A plain request is enough to start it, such as this prompt from the plugin's listing: "Build a site widget that displays a product carousel".